The bash tool definition is one of two tool-related input costs in a Claude API request that offers Claude a shell. The other is the tool use system prompt, a per-model addition that applies whenever a request contains any tool. The bash definition's tokens (325 on Claude 4.7 and later models and Claude Mythos Preview, 244 on Claude 4.6 and earlier models) are added on top of that system prompt and do not replace or include it.